**Q: Our agent asks the MCP server for its tools constantly, which feels wasteful. Does the server tell us how long we can hang on to the list?**

It does, through `ttlMs`. In the Model Context Protocol (MCP) 2026-07-28 schema, `ListToolsResult`, the result of a `tools/list` request, has a required numeric field named `ttlMs`. It is a hint from the server indicating how long the client MAY cache the response before re-fetching it.

The unit is milliseconds, so `"ttlMs": 300000` means five minutes and `"ttlMs": 3600000` means one hour. If you know HTTP caching, the semantics are analogous to the `max-age` directive of `Cache-Control`. Caching is permitted rather than mandatory, since the wording is that the client MAY cache for that period.